**Q: My page has a menu item I want pointed at but not activated. I believe the Messages API browser tools can move the mouse onto an element without clicking it. Is that correct?**

That's correct. The `hover` action in the Claude Messages API browser toolset moves the cursor to a coordinate or an element and does not click. Its input type, `BrowserHoverInput`, has a `target` field of type `BrowserClickTarget`, which comes in two forms: a point in viewport pixels, or an element reference returned by an earlier `read_page` or `find` result. An optional `tab_id` picks the tab. Both target forms:

```json
{ "target": { "type": "coordinate", "x": 200, "y": 120 } }
```

```json
{ "target": { "type": "ref", "ref": "ref_7" } }
```

References are scoped to the tab that produced them and go stale after navigation or a major re-render.